**Deciding the next change in an eval hill-climbing round**

Sometimes the next edit to a Claude-powered app is obvious: a particular fix was requested by name, or the previous eval round's outcome indicates exactly what to do. Such a round needs no transcript analysis, and the change is written straight into `vN/change.md`, where `vN` is the round's directory. When neither condition holds, the proposal comes from a single newly started subagent launched through the Claude Code Task tool. This subagent is known as the analyzer.